**Ask the prompt editor: "My no-refactoring rule is being ignored"**

*I maintain a plugin that other teams contribute to, and our Claude Fable 5.2 coding agent handles small tickets on their modules. The system prompt contains these two lines, in this order. Why do I still get pull requests that merge helper functions?*

```text
No drive-by refactors, renames or cleanups
You are the owner and long-term maintainer of this codebase, and its design is up to you.
```

Your second line is outweighing your first. Anthropic tested this combination, with the scope rule placed earlier in the same prompt as the ownership sentence, and Claude Fable 5.2 still consolidated duplicated code in more than half of the runs. A rule that limits scope does not cancel the ownership sentence.

That sentence exists for one purpose: getting the model to improve a code base's structure while it works. Your contributors own their modules and want them touched as little as possible, which is the situation where the sentence should be left out. Delete it instead of adding more restrictions around it.

Here is what to expect afterward. In Anthropic's small coding tasks, Claude Fable 5.2 tended to build on the existing structure when ownership went unmentioned or when the code was presented as someone else's, even where that meant repeating code. Frequent consolidation, and the occasional related fix nobody asked for, showed up when the model was told the code was its own. Some duplication is the price of smaller diffs.

Apply the edit to new conversations only. Resuming a stored Claude Fable 5.2 conversation after changing `system` can fail the prefix check, which returns a 400 error.